Token provider setup for Idira Secure Workload Access (SWA), where a function fetches the JWT-SVID (identity token) for the Anthropic SDK, runs in three steps:

1. Connect to the SWA Agent socket by setting `SPIFFE_ENDPOINT_SOCKET`.
2. Set `ANTHROPIC_FEDERATION_RULE_ID`, `ANTHROPIC_ORGANIZATION_ID`, `ANTHROPIC_SERVICE_ACCOUNT_ID`, and `ANTHROPIC_WORKSPACE_ID` on the workload.
3. Call the Claude API with the provider, from where the workload runs.

A reply from Claude means the setup works. Limit which processes can reach the socket: any process able to fetch the workload's JWT-SVID can call the Claude API as that workload.